A community college instructor who teaches business writing has watched her students start using AI tools on their memos. Her current assignments neither help students get better at working with AI nor show her who does it well, and she wants coursework that does both.

The lesson "Designing assignments for AI Fluency," part of Claude Academy's Teaching AI Fluency course, is built for that goal. It helps educators design assignments through which students both develop AI Fluency and demonstrate it. The lesson's video covers three design principles, presents several assignment types, and offers strategies for handling the extra content that AI-enhanced assignments generate. After watching, she can complete the lesson's exercise, "Assignment Architecture," in which she works with an AI to create a comprehensive assignment that develops and assesses AI Fluency.